A news aggregator tags thousands of headlines a day through the Claude API. After its developer moves the job to a Claude 5 model, changing only the model name, the bill goes up even though the tags are as short as before.

Claude 5 and later models think by default, and thinking is billed as output. Code written for a model where thinking is off by default starts paying for thinking once it runs on these models.

The recommended step is to lower effort and measure the result. Each response reports the tokens spent on thinking in this field:

```text
usage.output_tokens_details.thinking_tokens
```

The developer can run a sample of headlines at the current effort, run it again at a lower effort, and compare the field before and after to see how much thinking the change removed.